A chief operating officer is redrawing her company's org chart and cannot decide whether the people in charge of AI should sit in one central group or inside the business units. She looks for a firm that has already made the choice.

T. Rowe Price did both. Its use of Claude runs under an AI leadership model that the firm announced in August, ahead of the September 10, 2026 expansion of Claude announced with Anthropic. The model places AI leaders inside two parts of the business, Investments and Global Distribution. It also charges T. Rowe Price Labs, the firm's enterprise AI and data innovation hub, with evaluating and scaling AI across the firm. All three of the firm's Claude uses in its investment process, which are research, multi-step processes and tool building, operate under this structure.